"Prototype, dogfood, productionize" is Rule 5 in "The Claude Code guide for startups" (Michael Segner, August 20, 2026). It rests on a flywheel that the guide places at the heart of many featured startups' development process: building with AI helps them create disruptive products with AI. The guide argues that developers who advance their agentic coding practices gain a stronger grasp of the model's capabilities and insight into how harness design evolves at the frontier. They can then apply that to their own agents and products.